An administrator asked a teammate to export the organization's Claude audit log before going on leave. The file is not on the shared drive, and she cannot tell whether the export was never requested or never picked up.

The Claude Compliance API feed at `GET /v1/compliance/activities` separates the two steps. `audit_log_export_started` records that an audit log export was initiated. `audit_log_export_accessed` records that the export file was accessed or downloaded via signed URL. Putting both names in the `activity_types[]` filter shows how far the teammate got. Claude Code network activity exports are tracked under a different type, `ccr_agent_proxy_network_events_listed`, which records that such an export was accessed for the given hour.